After deploying a tunnel so that Claude can query a retailer's pricing service, an operations developer notices that one of his tokens runs out within a week. He starts drafting a recurring reminder to get it reissued, worried that the install will stop without it.

The reminder is unnecessary. That short-lived credential is the setup token of an MCP tunnel in Claude Enterprise. Its job is to let the setup component of the tunnel stack add, view, and revoke the tunnel's certificate authorities (CAs). It comes with a lifetime of either 1 day or 7 days.

A running install has no use for the setup token. The right follow-up is for an Owner (Owner or Primary Owner) to revoke it once setup is finished. The developer asks for a new one later, when the CA has to be replaced.